**Google Slides plugin connected. How do I get Claude to find a deck by its title or start a new one?**

Connect Google Drive too. With the Google Slides plugin from the Claude marketplace, Claude works on presentations that you link to, so the usual way to point it at a deck is to give it the link. Finding a presentation by name and creating a new presentation are the two tasks for which the plugin's listing says to connect Google Drive as well. If you already have the link to an existing deck, the Google Slides plugin is what lets Claude read and edit it.